The Markdown body of a Claude Managed Agents definition file changes meaning with the file type. Under `agents/<name>.md`, `ant apply` treats it as the agent's system prompt. Under `deployments/<name>.md`, the file for a scheduled deployment (beta), it becomes a `user.message` kickoff, the message that starts a run. An Outcome kickoff is written differently: `initial_events` goes in the deployment's frontmatter and the body stays empty. A deployment file uses the body or `initial_events`, never both.